Where can a test credential come from when a remote Model Context Protocol (MCP) server requires OAuth? A guided flow can produce an `access_token`, which then fills the token field of a server definition for Claude's beta MCP connector in the Messages API:

```json
{
  "type": "url",
  "url": "https://example-server.modelcontextprotocol.io/sse",
  "name": "example-mcp",
  "authorization_token": "YOUR_TOKEN"
}
```

The guide is the MCP inspector. It needs Node.js, starts with `npx @modelcontextprotocol/inspector`, and serves here as a way to get a token for testing.